Anyone who opens an unencrypted database dump from self-hosted Claude Managed Agents can read every session's history, which is stored there as plain text. The pre-upgrade backup therefore sends the dump through a pipe to `age`, which encrypts it with your public backup key, `cma-backup.agepub`. That final part is identical on Docker Compose and Kubernetes:

```bash
age -r "$(cat cma-backup.agepub)" -o cma_server-<old-version>.dump.age
```

Put the old release's number where `<old-version>` stands. If a file with the resulting name is already there, `age` overwrites it, so use an unused name.